Create User Profile is the endpoint of the Claude platform's User Profiles API that adds a new profile:

```
POST /v1/user_profiles
```

Calling it registers one of the platform's end customers. The call returns an ID, and the platform sends that ID on the requests it makes for that customer, which is how those requests name who they are for.